**The "untagged" report that is always empty**

A landscaping firm asks staff to put a job code on each claude.ai project. The developer's report of projects without one tests for a null value and finds none, week after week.

In the Compliance API for Claude Enterprise, tags such as a cost code come in a `tags` object from Get project details; List projects doesn't return them. That object is never `null`, so the test should look for an empty object:

```python
untagged = project["tags"] == {}
```

An empty object doesn't always mean staff forgot. `tags` is also `{}` in cases such as a deleted project or an organization that isn't eligible for tags. When the API can't read a project's tags, the request fails with a 503 error, which the report should retry with backoff and keep out of the untagged list.